A clinic-scheduling vendor generates agent definitions from a customer onboarding form, and the addresses people type are messy: capital letters in the host, a stray slash at the end, sometimes the default port spelled out. The developer is about to write a cleanup function so that stored logins line up with the servers.

For those variations, Claude Managed Agents already does the cleanup. A vault MCP credential (a stored token for a Model Context Protocol server) is matched by its `mcp_server_url` in normalized form, not byte for byte. Scheme and host are lowercased, and default ports and trailing slashes are stripped. So `https://Tools.Example.com/mcp/` matches `https://tools.example.com/mcp`. Three differences do break the match and are the ones worth validating: a different path, a different subdomain such as `eu.tools.example.com`, and a non-default port. With no match, the connection is attempted unauthenticated.